**`pause_turn` in the Claude Messages API**

`pause_turn` is a value of the `stop_reason` field, which every successful Messages API response carries to explain why Claude stopped generating. The API returns it when the server-side sampling loop reaches its iteration limit while running server tools, such as web search. By default, that loop allows 10 iterations for each request. A response with this value is a paused turn, and the application lets Claude finish it by sending the assistant content back in a new request.